# Design note: where connection keys may come from in Claude Desktop on 3P

Unless a label says otherwise, a Claude Desktop on 3P key can be set in an MDM (mobile device management) profile, set in the local configuration file, or returned from a bootstrap server. Some keys also work with the Admin Console. Our rollout uses four keys with special rules.

**`egressProxyUrl` and `egressProxyPacUrl`.** These proxy keys are MDM only, which permits an MDM profile or the local configuration file. A bootstrap response containing them is ignored for those keys, and the Admin Console does not offer them. If the profile carrying either key consists only of app-behavior keys, the app disregards user or server values that could undo it, so any such value we use also goes into MDM.

**`inferenceGatewayBaseUrl`.** This string (since version 1.2581.0) is the full URL of the inference gateway endpoint. Bootstrap delivery adds two conditions:

- *Consent required.* The value applies only after the user approves it, unless machine-scoped device management set the bootstrap server's address. `trustBootstrapDelivery` overrides that default.
- *Origin-pinned.* The URL must share the origin of `bootstrapUrl`, or Claude Desktop drops it. Setting `bootstrapOidc` lifts the limit.

Neither condition applies to a value set in an MDM profile, the local configuration file or the Enterprise Admin Console.

**`inferenceGatewayApiKey`.** The API key for the configured gateway (string, since version 1.2581.0) is not available in the Admin Console.

**Decision.** All four keys go in the MDM profile, where the gateway URL needs no approval and has no origin limit.